An organization in TRES Finance with no cost basis strategy shows up as a null result or an error from the strategy query. Claude then lists every available method, asks the user to choose, and saves the answer with this mutation:

```graphql
mutation UpdateCostBasisStrategyByDate(
  $defaultStrategy: CostBasisStrategy!,
  $strategyPeriods: [CBStrategyPeriodInput]!
) {
  updateCostBasisStrategyByDate(
    defaultStrategy: $defaultStrategy,
    strategyPeriods: $strategyPeriods
  ) {
    success
    message
  }
}
```

For a single default, `strategyPeriods` is left as an empty array. When the query instead returns a valid `defaultStrategy`, Claude skips the question and moves on. This logic is the strategy gate of tres-cost-basis, a skill in the TRES Finance plugin for Claude Code.